**Q: Got a 400 creating a skill version on the Claude API. Which error codes could it be?**

The beta Create Skill Version endpoint, `POST /v1/skills/{skill_id}/versions`, has five specific error codes that come with HTTP status 400:

- `claude_code_key_creator_not_member`
- `cmek_key_disabled`
- `cmek_key_network_blocked`
- `organization_on_hold`
- `storage_quota_exceeded`

Read `error.details.error_code` in the response body to see which one applies. The endpoint has one more specific code, `cmek_context_unavailable`, but that one arrives with HTTP status 503, so it won't explain a 400. Keep in mind that the method can also return the general HTTP errors that any Claude API method can return.